After one round of edits, the product-description prompt that Marcus sends to Claude on Vertex AI scores better than before, though still short of what his online shop needs. He wonders whether to ship it as is or go back to the beginning and redefine everything.

Neither is called for. Claude Academy's course Claude with Google Cloud's Vertex AI teaches a five-step prompt engineering cycle: set a goal, write an initial prompt, evaluate it, apply prompt engineering techniques, and re-evaluate. Only the last two steps are repeated. Marcus applies another technique, runs his evaluation again, and continues that loop until he is satisfied with the performance. Each iteration should show a measurable improvement in his evaluation scores, so he compares the new score with the previous one after every pass.